**`workspace.settings.instructions` in Python**

`workspace.settings.instructions` is the attribute that holds a Slack workspace's instructions setting on a workspace object from the Claude Tag API (beta, Claude Enterprise organizations only). The Anthropic Python SDK fetches that object with Get Slack Workspace:

```python
client = anthropic.Anthropic()

workspace = client.beta.organization.claude_tag.slack_workspaces.retrieve(
    "slws_011CZkZnWa7xPc3uJfZe5LgT"
)

print(workspace.settings.instructions)
```

The string passed to `retrieve` is an `slws_` ID. It comes from a lookup, meaning List Slack Workspaces filtered by Slack's own workspace ID.